Extra instructions and extra output both consume tokens, and a plugin that asks Claude for educational explanations alongside code adds both. One plugin in Anthropic's `anthropics/claude-plugins-official` repository tells prospective users, in a line marked WARNING, to install it only if they accept that token cost. That plugin is the Explanatory Output Style plugin for Claude Code, and the warning appears in its README.